While writing his first tool-using chatbot, a computer science student named Wei prints whatever text comes back and ignores everything else in the response. Now and then the screen is empty and he cannot say why.

The field he skipped is `stop_reason`, which says why Claude stopped. Without checking it, a refused or cut-off reply could look like an empty answer. The TypeScript client in the Model Context Protocol (MCP) tutorial "Build an MCP client" (docs version 2026-07-28) handles `refusal`, `max_tokens` and `tool_use` individually. Any other value, usually `end_turn`, counts as a complete reply. After the `refusal` and `max_tokens` checks, the code reads:

```typescript
if (response.stop_reason !== "tool_use") {
  if (response.content.length > 0) {
    this.messages.push({ role: "assistant", content: response.content });
  }
  break;
}
```

An empty reply isn't stored, because the Messages API rejects an empty assistant message.